**Reference card: what goes where in a Claude tool round**

Applies to the Claude API on models with preserved thinking (for example `claude-opus-5-6`, `claude-mythos-5-2`), where altering earlier content can invalidate later thinking blocks. A round is a `tool_use` block from the assistant and the `tool_result` that answers it.

**Open call.** Return the thinking of the turn whose tool call is still open, so that Claude finishes the round with its reasoning.

**Adjacent thinking blocks.** Those with nothing between them in a turn are checked together. Keep the whole run or omit the whole run.

**Operator instruction.** On a model that accepts system messages, the sequence is:

1. `assistant`: the `thinking` block (`"thinking": ""` with a `signature` is valid), then `tool_use`.
2. `user`: the `tool_result`.
3. `{"role": "system", "content": "Plan mode is off. You can edit files."}`

**A round your application writes.** To deliver a file's text, declare a file-reading tool on the first request or add it later in a system message, and have your code answer Claude's calls to it. Once the next user message is in place, append the call and, directly after it, the result:

```json
[
  { "role": "assistant", "content": [
    { "type": "tool_use", "id": "toolu_app_agents_md_1", "name": "read_file", "input": { "path": "AGENTS.md" } }
  ]},
  { "role": "user", "content": [
    { "type": "tool_result", "tool_use_id": "toolu_app_agents_md_1", "content": "The file's text" }
  ]}
]
```

Claude answers after that. Both messages remain, and each new file version adds another pair under a fresh `id`.

**A result with injected instructions.** Swap its content for a brief note like "Removed." The `tool_result` block stays because its `tool_use` needs one. Delete the `thinking` and `redacted_thinking` blocks that follow, inspect the tool calls made since, and reverse any that acted on the injection.